**Is it true that someone found Claude Fable 5 both better and faster than Opus 4.8 on spreadsheet work?**

Yes. A customer quoted on Anthropic's Claude for financial services page reported that Claude Fable 5 beat Opus 4.8 on what it called its "everyday spreadsheet suite," and that the lead held at every effort level. Speed improved alongside quality: Claude Fable 5 used fewer turns and finished runs 25–30% faster. The figures come from that customer's own spreadsheet suite, so the 25–30% range describes its runs comparing Claude Fable 5 with Opus 4.8, not a general guarantee for every spreadsheet workload.